The `errors` object of a hillclimb/v2 `Variant` has three properties: two plain numbers, `total` and `truncated`, and `by_class`, a map from class to number.

```ts
errors?: { total: number, by_class: { [cls]: number }, truncated: number }
```

A `Variant` is one version compared in an eval's `state.json`. This optional field covers failed attempts from `errors.jsonl` along with rows marked `status:truncated`, and none of those attempts enter the means.